`type` and `transport` state the transport in different ways in the example MCP Registry `server.json` below, which combines remote and non-remote installation of a Model Context Protocol (MCP) server. The `remotes` entry carries `type` directly, set to `"streamable-http"`. The npm `packages` entry uses a nested `transport` object, `{"type": "stdio"}`, alongside `registryType`, `identifier` and `version`. The MCP Registry is in preview, so breaking changes may occur.

```json
"remotes": [
  {
    "type": "streamable-http",
    "url": "https://email.example.com/mcp"
  }
],
"packages": [
  {
    "registryType": "npm",
    "identifier": "@example/email-integration-mcp",
    "version": "1.0.0",
    "transport": {
      "type": "stdio"
    }
  }
]
```